# Questions about duplicates, gaps and consistency in MCP Events

These answers concern the MCP Events extension (SEP-3415, created 2026-10-05), through which an agent reacts to upstream events such as a GitHub push or a Slack message.

**The same event arrived twice after a reconnect. Is the server at fault?**
Duplicates can arise during reconnection, and exactly-once delivery is not a protocol-level guarantee. Each event has an `eventId`, which lets the client detect and discard repeats within a subscription.

**Which sequence number orders events from two subscriptions?**
There is none. The extension has no sequence numbers, logical clocks or cross-subscription ordering constraints, and it does not promise transactional consistency. Its cursors, opaque positions in the event stream, exist so that a client can pick up where it stopped after a disconnect or crash.

**What should a client do on `truncated: true`?**
It SHOULD persist the fresh cursor that comes with the flag and SHOULD regard the flag as a possible gap in delivery. Where missing events would matter, one remedy is to fetch authoritative state again with tools.

**Does that apply when `cursor` is always `null`?**
No. Such an event type has no replay and therefore no position to advance past. `truncated` SHOULD be `false` for it, and clients SHOULD ignore the field.

**Can an agent act on the payload alone?**
Clients and agents should be built to cope with repeated and out-of-order events. An agent that needs firmer guarantees should use tools to read the authoritative state rather than relying solely on payloads.

**Can a server offer more than the protocol does?**
Yes. Since the cursor is opaque, a server can encode in it whatever stronger guarantees call for.